**An ending the catalog importer has never seen**

A furniture marketplace turns sellers' free-text listings into fixed-format records, using structured outputs on the Claude API so that Claude's reply follows a schema. The importer branches on why each response stopped and crashes on any value it doesn't know. An upgrade from a Claude 5.5 model is scheduled.

One more branch is needed first. On December 21, 2026, Anthropic introduced the stop reason `schema_enforcement_failed`. In rare cases on models later than Claude 5.5, a response that uses structured outputs or strict tool calls can stop with it. It means that the output didn't match the schema, so the importer shouldn't save that reply as a valid record.

Before switching models, the developer should handle `schema_enforcement_failed` in code and update the SDK. Anthropic also pointed developers to its guidance on troubleshooting structured outputs and on nonstandard keywords.